**Q: I tried MCP Tunnels with Docker Compose and now I'm moving to Kubernetes. Where do the settings from my gateway YAML file go?**

They move into your Helm values file. The MCP Gateway, the Anthropic-provided component of MCP Tunnels (private beta) that terminates inner TLS and routes requests to your MCP servers, reads its configuration from YAML in both deployment styles.

With Docker Compose, you write that file yourself as `config/mcp-gateway.yaml`. With Helm, you set the same fields under `gateway.config.*` in the values file. Three settings don't need to be carried over, because the chart manages them for you: `listen_addr`, `tls` and `tunnel_domain`. Fields such as `routes`, `log_level`, `shutdown_timeout` and the `upstream` options are the ones you set under `gateway.config.*`.